**Will the credentials file check reject our identity provider's URL?**

*I heard that newer Claude Desktop builds refuse any Google credentials file containing a non-Google address. Ours has our identity provider in `credential_source.url`. Are we stuck?*

No, the rule is narrower than what you heard. The check in Claude Desktop 18.57950.2 and later, on 3P with Google Cloud's Agent Platform (formerly Vertex AI), allows the address in `credential_source.url` to be your identity provider's. It also accepts the files that Google's own tools write. Refusals concern a `token_url` or `service_account_impersonation_url` outside Google's services, or a `universe_domain` other than `googleapis.com`. One exemption exists on macOS and Linux: Claude doesn't check a file that only root can change, provided that it sits in folders that only root can write.